**Worked example: finishing a cut-off essay from Claude Opus 5.6 (Python SDK)**

A writing app streams a long essay from `claude-opus-5-6` through the Claude Messages API, and the network drops partway through. Claude Opus 5.6 belongs to the Claude 4.6 and later group, so recovery takes three moves: keep everything that arrived before the error, send a continuation request, and stream the remainder from the break.

```python
import anthropic

client = anthropic.Anthropic()
messages = [{"role": "user", "content": "Write an essay on lighthouse design."}]
received = []

try:
    with client.messages.stream(
        model="claude-opus-5-6", max_tokens=1024, messages=messages
    ) as stream:
        for text in stream.text_stream:
            received.append(text)
except Exception:
    partial = "".join(received)
    messages.append({
        "role": "user",
        "content": f"Your previous response was interrupted and ended with {partial}. "
                   "Continue from where you left off.",
    })
    with client.messages.stream(
        model="claude-opus-5-6", max_tokens=1024, messages=messages
    ) as stream:
        for text in stream.text_stream:
            print(text, end="", flush=True)
```

The role of the added message is `user`. On Claude 4.6 and later models the saved text travels inside a user turn next to an instruction to carry on. Claude 4.5 and earlier models work differently: there the saved text opens a new assistant message.

The example saves only text, and that matches what can be salvaged. A streamed message may hold `text`, `tool_use` and `thinking` blocks, but a half-received tool use or thinking block cannot be partially recovered. The resume point is always the most recent text block.

This code would be wrong for a request that used structured outputs or strict tools. After an interruption, such a stream's partial output is thrown away and the request is sent again.